A customer who approves your app again shortly after a failed unlink can lose that fresh connection, depending on how you clean up. It happens when you answer a `503` by repeating the Claude API's `POST /v1/user_profiles/{id}/unlink` with backoff, because the repeat ends the new connection along with the old ones. That approach also has a time limit of a day from the first request. Revoking each previously stored `connection_id` through `auth.claude.com` spares the new connection. This applies to Linked billing under the Claude Platform OAuth beta.